Someone who finished creating a Claude Console organization without entering a tax number has not lost the chance to provide one. The same holds for an organization whose recorded number needs to change. Both cases are handled after sign-up by adding or updating the organization's tax or VAT ID. Entering that ID during sign-up is the other route, and it is open only when the person's location makes the option available.